**Distributed tracing in Claude Code (beta)**

Distributed tracing is a beta part of Claude Code's OpenTelemetry export. It sends spans, the individual units of work that make up a trace, and those spans link a user prompt to the API requests and tool executions that the prompt triggers. Tracing is an optional signal alongside metrics and events. It is off by default, so Claude Code exports no spans until someone turns it on explicitly.